**Looping over `choices` to pick the best candidate: worth keeping for Claude?**

*My Python evaluation script iterates through `response.choices`, scores each candidate and keeps the winner. I've just changed the OpenAI SDK base URL to the Claude API. Does that loop still do anything?*

It will run exactly once. Anthropic's OpenAI SDK compatibility layer, which lets an official OpenAI SDK call Claude models, returns a `choices[]` array whose length is always 1. The request side matches: `n` must be exactly 1, and any other value returns a 400 error. With one reply per call there is nothing to rank, so you can read index 0 directly:

```python
response = client.chat.completions.create(
    model="claude-opus-5-6",
    messages=[{"role": "user", "content": "Suggest a name for a bakery."}],
)

print(response.choices[0].message.content)
```

Here `client` is an `OpenAI` client created with `base_url="https://api.anthropic.com/v1/"`.